A website builder has a custom file-writing tool, and its editor relies on finely streamed tool calls for the live preview. On Claude Opus 4.5 the developer switched this on with a request header. She is now moving to Claude Opus 5.6 and wants to keep the preview.

The feature is fine-grained tool streaming, and its switch moves from the request header to the tool. When migrating Messages API code from Claude Opus 4.5 or Claude Opus 4.1 to Claude Opus 5.6, remove the `fine-grained-tool-streaming-2025-05-14` beta header. In its place, set `eager_input_streaming: true` on each user-defined tool that needs fine-grained streaming.

She adds the setting to the file-writing tool and skips tools that don't need it. If the request then uses no beta feature, it goes through the SDK's standard Messages method.